**Create a Telemetry Destination (Claude API)**

Create a Telemetry Destination is the Claude API operation that registers an OpenTelemetry destination for an organization. It is called with a `POST` to the collection path:

```
POST /v1/organizations/telemetry_destinations
```

That path is also the root of the whole Telemetry Destinations group of endpoints. The operations that list, retrieve, update, delete and test destinations all live under `/v1/organizations/telemetry_destinations`, and those that act on a single destination add its `{destination_id}` after the root.